# Version Reference: What Claude Code 2.1.170 to 2.1.174 Brought to Daily Use

When a feature seems absent from Claude Code, the installed version is the first thing to compare. `claude --version` prints it. The entries below match some June 2026 additions to the releases that carried them.

**2.1.170, June 9, 2026.** This release introduced Claude Fable 5. The announcement called it a Mythos-class model that Anthropic had made safe for general use, with capabilities beyond those of any model it had made generally available. Users were told to update to 2.1.170 for access.

**2.1.172, June 10, 2026.** Browsing a marketplace's plugins in `/plugin` gained a search bar. For telemetry, the OTEL metric `claude_code.lines_of_code.count` gained an attribute named `model`. In `/code-review`, the `ultra` option stayed visible to people who were not signed in to claude.ai, and it came with an explanation that the cloud review requires a claude.ai account.

**2.1.174, June 12, 2026.** Fullscreen users received `wheelScrollAccelerationEnabled`, a setting for turning off mouse-wheel scroll acceleration in that mode. VS Code users received usage attribution in the Account & usage dialog, opened with `/usage`. It reported cache misses, long context and subagents, and it broke usage down by skill, agent, plugin and MCP for the last 24 hours or 7 days.

| Need | Release that added it |
|---|---|
| Access to Claude Fable 5 | 2.1.170 |
| Plugin search in `/plugin` | 2.1.172 |
| Disabling wheel acceleration in fullscreen | 2.1.174 |
| Usage attribution in VS Code | 2.1.174 |